Andre supervises two junior designers at a sports nutrition company. What he wants from a review of their packaging mockups and ads is something he can split up and hand out, and he dreads having to dig filenames out of several paragraphs of commentary.

The fix is to name the deliverable in the prompt when auditing the folder in Claude Cowork. Andre tells Claude Opus 5.5 how to group the findings and what to return for each one:

```
Group the findings as Logo, Color, Legal, Claims. For each item give me filename, issue, guideline value, asset value, and confidence.
```

Claude Opus 5.5 follows a format instruction like this closely, so the result is a structured list he can act on instead of prose. The logo and color groups go to one designer, the legal and claims groups to the other.